**`go get` the main SDK is done, so why is there a separate step for MCP?**

*I want Claude to call the tools on my MCP (Model Context Protocol) server from Go. Which package does the translation, or is that on me?*

The Claude API's Go SDK does the translation through its `mcp` package, which you install first:

```
go get github.com/anthropics/anthropic-sdk-go/v2/mcp
```

That package turns an MCP server's tools into tools for the beta tool runner (`BetaToolRunner`), the SDK's automatic tool use loop. Don't convert the tools' schemas or their results yourself. One other route exists: when the MCP server is remote and the API can reach it, the MCP Connector covers that case.